**How a self-hosted agent's memory changes reach the store**

When a Claude Managed Agents session runs in a sandbox that you host, stored memory has to get into that sandbox and the agent's edits have to get back out. The SDK workers for Python, TypeScript, and Go do both jobs: they place a downloaded copy of every attached store at its `mount_path` and sync what the agent changes back. This is memory store support for self-hosted sandboxes, added on August 19, 2026.